Devika maintains a booking assistant for a chain of yoga studios. Some buttons that it must press are ordinary page elements, while others she can only locate by position on the screen. She asks whether these cases need two different actions.

One action covers both. In the Claude beta Messages API, the browser toolset's `left_click` action, whose input type is `BetaBrowserLeftClickInput`, left-clicks either at a viewport coordinate or on an element by reference. A coordinate is a point in viewport pixels. A reference is a string such as "ref_7" returned by a prior `read_page` or `find` result; references are scoped to the tab that produced them and become stale after navigation or a major re-render.

The API writes the two kinds of target like this:

```json
{"type": "coordinate", "x": 540, "y": 320}
```

```json
{"type": "ref", "ref": "ref_7"}
```